Aisha, a solo developer, planned two chores for her Model Context Protocol (MCP) server: a master list of tools to update whenever she adds one, and checks at the start of every function to confirm that inputs have the right type.

The MCP Python SDK covers both. Putting the `@mcp.tool` decorator on a function registers the tool automatically, so there is no list to maintain. Type hints on the function's parameters provide automatic validation. In this version 1 example, `mcp` is a `FastMCP` server, `Field` comes from Pydantic and `docs` is a dictionary:

```python
@mcp.tool(
    name="read_doc_contents",
    description="Read the contents of a document and return it as a string."
)
def read_document(
    doc_id: str = Field(description="Id of the document to read")
):
    return docs[doc_id]
```

The decorator handles registration, and the `str` hint on `doc_id` supplies the validation.